Halfway through each long job, a subtitle-timing service halts Claude Sonnet 4.6, copies the transcript into a request to Claude Opus 4.8, and pastes the reply back in. The glue code keeps growing.

On the Messages API, Claude Platform's advisor tool (beta) handles that consultation server-side. The working model, called the executor, asks an advisor model, which reads the conversation and returns a plan or course correction. Setup takes three steps:

1. Keep `claude-sonnet-4-6` as the top-level `model`.
2. Add an entry to `tools` whose type is `advisor_20260301` and whose own `model` field is `claude-opus-4-8`, a valid advisor for Claude Sonnet 4.6.
3. Send the beta header `advisor-tool-2026-03-01`.

This tool also takes `max_uses`, `max_tokens` and caching options. Those belong to the Messages API version only; the advisor setting in Claude Managed Agents doesn't have them.